Trying to be helpful, Jamal created a demo login for his photo-archive server and was about to paste the password into his Claude Connectors Directory submission so that reviewers could try it.

He shouldn't: credentials must not be put in the portal. The Test & launch step at claude.ai/directory/manage asks for something else, namely confirmation that the author has personally run every tool. Jamal can do that through MCP Inspector, or by adding the server to Claude as a custom connector and calling each tool from a conversation.

Test access comes up only if the listing goes to Verified review, the review for the directory's **Verified** label. In that case a reviewer asks for it by email. Jamal keeps the demo login aside, runs his tools, and confirms.